# Troubleshooting: a Go MCP server doesn't show up in Claude for Desktop

**Symptom.** You compiled a Model Context Protocol (MCP) server with the MCP Go SDK, but Claude for Desktop shows no MCP UI elements. Those elements appear only when at least one server is properly configured, so work through the configuration.

**Is the config file in the right place?** It is named `claude_desktop_config.json`, and you have to create it yourself if it is missing.

- macOS: `~/Library/Application Support/Claude/claude_desktop_config.json`
- Linux: `~/.config/Claude/claude_desktop_config.json`
- Windows: `$env:AppData\Claude\claude_desktop_config.json`

**Is the server under the right key?** Servers belong inside `mcpServers`.

**Is the path absolute?** For a compiled Go server, `command` is the only field, and it must hold the full path to the binary. Running `pwd` (macOS or Linux) or `cd` (Windows Command Prompt) in the project directory prints the folder portion.

```json
{"mcpServers": {"weather": {"command": "/ABSOLUTE/PATH/TO/PARENT/FOLDER/weather/weather"}}}
```

**On Windows, are the separators and extension correct?** The JSON path takes double backslashes (`\\`) or forward slashes (`/`), and it has to end in `.exe`:

```json
{"mcpServers": {"weather": {"command": "C:\\ABSOLUTE\\PATH\\TO\\PARENT\\FOLDER\\weather\\weather.exe"}}}
```

**Did you restart?** Saving the file is followed by a restart of Claude for Desktop.

**Is the app current?** An existing installation should be updated to the latest version before you test a server. The latest version is available at https://claude.ai/download.